**What is Windows-MCP, and where do I find it for Claude?**

Windows-MCP is a plugin listed in the Claude marketplace, at claude.com/marketplace/plugins/windows-mcp. The listing's one-line summary calls it an "MCP Server that enables Claude to interact with Windows OS". In practical terms, it is a server that gives Claude a set of tools for acting on the Windows operating system, among them App, PowerShell, FileSystem, Screenshot, Click and Type. The marketplace page carries an "Add to Claude" link, and it describes the underlying project as open-source.